The Memory page of the dashboard in Anthropic's Ship Your First Managed Agent workshop shows, in Part 3, the notes the agent wrote to its notebook, a read-write memory store. A version history shows which session wrote them. When a later session receives the same three on-call pages, the commander agent starts from its own notes. According to the workshop README, it sometimes answers straight from them in under a minute and sometimes sends the investigator agents back out to re-check what they say.